**Which Claude Opus model works without turning retention on?**

*Short version: I hit the Claude API's data retention 400 and want an Opus model that leaves our zero data retention as it is.*

Claude Opus 5.5 (`claude-opus-5-5`). It has no data retention requirement, so calling it lets your organization keep zero data retention instead of enabling 30-day retention on a workspace, a setting that would cover that workspace's requests to every model.

Claude Opus 5.6 isn't ruled out, but it takes a check first: find out whether your organization can become eligible for it under legacy zero data retention (Legacy ZDR). Enterprise Frontier Safeguards is a further route to keeping zero data retention, open to organizations that qualify for it.